Every front-end of the Model Context Protocol (MCP) Inspector V2, whether it runs in a browser, on the command line or as a terminal UI, is meant to rely on one common set of MCP and protocol interfaces. Those interfaces come from a new shared-code architecture built by the Inspector V2 Working Group, and the name of that architecture is Inspector Core.